Before an e-learning company rolls out a cost control across its services, an engineer audits which Claude models accept it. Some services call the Messages API and others run on Managed Agents. The control is effort, which sets how many tokens Claude spends per response. On the Claude API, both products support it on the same models:

- Claude Fable 5.2, 5.1 and 5
- Claude Mythos 5.2, 5.1, 5 and Claude Mythos Preview
- Claude Opus 5.6, 5.5, 5, 4.8, 4.7, 4.6 and 4.5
- Claude Sonnet 5.6, 5.5, 5 and 4.6
- Claude Haiku 5.5

Messages API services set `output_config.effort`, and Managed Agents services set `effort` on the agent's model object or in a session's model override. Claude Opus 4.5 is deprecated on Anthropic-operated platforms. The list applies to the Claude API; cloud platforms such as Amazon Bedrock have their own model lists.